**Can I combine memory stores with a self-hosted Managed Agents sandbox on AWS or Google Cloud?**

No, on neither platform. On Claude Platform on AWS, a session on a self-hosted environment (tools running in your own container) cannot have a memory store attached, and the request is rejected at session create. Claude Models on Google Cloud (Anthropic managed) doesn't support memory stores on self-hosted sessions either. The limit applies to the self-hosted environment type, not to memory stores on those platforms generally. If an agent on either platform needs a `memory_store` resource, run its sessions in a `cloud` environment, where Anthropic runs the container and stores attach as usual.